**RBAC, ABAC and Continuous Authorization Compared**

Authentication establishes who an agent is, but Anthropic's guide "Zero Trust for AI agents" warns that even perfectly authenticated agents cause damage when granted excessive permissions. The authorization layer therefore enforces Least Agency, the principle that an agent receives only the access its specific function requires. The guide assigns one permission model to each of its three capability tiers.

| Tier | Model | What drives the decision |
|---|---|---|
| Foundation | Role-based access control (RBAC) with deny-by-default | Roles that match agent functions, each holding minimum permissions |
| Enterprise | Attribute-based access control (ABAC) with context-aware policies | Request attributes, including time, location, data sensitivity and risk score |
| Advanced | Continuous authorization with real-time policy evaluation | Evaluation at each action, informed by threat intelligence and behavioral analytics |

Under RBAC, anything not explicitly granted is blocked. The guide's illustration is an email-drafting agent, which needs email permissions and has no need for the finance department file share. It also says RBAC is "a starting posture, not a destination."

ABAC differs by letting context change the answer, with permissions adjusted dynamically. An agent might be restricted to operating hours so that it cannot be exploited outside them.

Continuous authorization differs in timing. It evaluates authorization at each action rather than at session start, and it revokes access immediately when risk indicators change. A compromised agent can thus have its credentials revoked the moment it fails a challenge.